**Q: After compaction I see a `tool_removal` entry nested in the summary block. Is it telling me to do something with my tools, or can I edit it out?**

It is a record, and you should leave it as it is. A `compaction` block in the beta Messages API is a summary that stands in for earlier messages. Under the `compact-2026-09-04` beta it can carry `tool_changes`, the entries that take the request's `tools` to the tool set in effect when the summarized messages end. A `tool_removal` entry (`BetaResponseToolRemovalBlock`) records a tool from the request's `tools`, or an MCP tool or toolset, that the compacted range withdrew.

```json
{
  "type": "tool_removal",
  "tool": {"type": "tool_reference", "name": "get_weather"}
}
```

Send the entry back unchanged along with the rest of the block.